An organization owner connects a new Slack Enterprise Grid to Claude Tag, and the connection is accepted, as a new workspace connection would be. The owner then tries to add one of the Grid's workspaces by hand and is refused, though that workspace gets set up automatically once someone first uses Claude there. Disconnecting the Grid, or a workspace, in claude.ai is refused too. Claude Tag read-only mode produces this mix of results. The associated Claude Tag API is in beta for Claude Enterprise organizations only.